**Forum thread: "We wrote our own agent loop. Did we have to?"**

*Question.* I maintain a Claude agent for a travel booking company. It is built on the Messages API, and much of my week goes to the agent loop (the code that keeps the agent going from one step to the next) and to running our tools. Does every way of building with Claude require this?

*Accepted answer.* No. There are three build paths for Claude, and yours is the only one that makes the developer write the agent loop. The Claude Agent SDK provides a loop, and Claude Managed Agents hosts one.

What you describe is the normal division of labor on the Messages API: you write the loop, and you run your own tools and infrastructure. In return you keep more control than either of the other paths offers.

With the Claude Agent SDK, two of your jobs are supplied for you, namely the agent loop and tool execution. The SDK still lives in a process that your team operates, so operating that process stays on your list.

Claude Managed Agents goes furthest. Anthropic hosts the agent loop, the tool execution and the runtime, which is more of the implementation than any other path offloads.

*Follow-up.* So who runs the environment in each case?

*Reply.* On the Messages API you run your own infrastructure. On the Claude Agent SDK you operate the process that the SDK runs in. On Claude Managed Agents the runtime is hosted by Anthropic.